**User hits stop while my tool is halfway through sending invoices. How do I keep it from finishing?**

You have to check yourself. When the Claude Managed Agents server closes a call in a session with async tools, such as at a `user.interrupt`, it writes an error result (for a custom tool, a `user.custom_tool_result` that you didn't send) and ignores your later answer. Your own code keeps running. Track results from the event stream, as in this Python snippet, and confirm that the call's ID isn't in `closed` before each step that can't be undone:

```python
closed: set[str] = set()

def note_result(event) -> None:
    if event.type == "user.custom_tool_result":
        closed.add(event.custom_tool_use_id)
```

A self-hosted worker can still run a closed call, so don't rely on the close to prevent the action there.